After swapping in a newer model, a solo game developer notices that his long coding sessions consume a different amount of his usage than before, even though his prompts are unchanged. He wonders what shifted.

His switch was from Claude Opus 4.6 to Claude Opus 4.7 in Claude Code, and Anthropic said in April 2026 that two changes in Opus 4.7 affect token usage. One is an updated tokenizer, the component that splits text into the tokens a model processes. The other is a tendency to think more at higher effort levels, especially on later turns in longer sessions, which describes his working style.

Anthropic said that, as a result, replacing Opus 4.6 with Opus 4.7 can take some tuning to reach the best performance, and that a few tweaks to prompts and harnesses, the setups built around the model, can make a big difference.